A school administrator asks Yusuf whether his company's software can export attendance reports by class. A second message asks when a new dashboard will ship, and Yusuf does not know.

For answering a product question, the `/draft-response` skill in Anthropic's customer-support plugin gives Claude a short approach. The reply leads with the direct answer, provides relevant documentation links, and offers to connect the customer with the right resource if needed. When the answer isn't known, the reply says so honestly, commits to finding out and gives a timeline.

A request of the second kind looks like this example from the skill:

```
/draft-response Acme Corp is asking when the new dashboard feature will ship
```

Claude's quality checks include confirming that the draft contains no product roadmap details that shouldn't be shared externally.